**Q: Honestly, I'm tired of writing code that finds the final content block and attaches a cache marker to it before each Claude API call. Can the API work that out itself?**

It can. Pass `cache_control` as a top-level parameter on `messages.create()` instead of attaching it to a particular block, and the Claude API places the prompt-cache breakpoint on the last cacheable block for you. The breakpoint is the point up to which the prompt prefix is cached.

This is the simplest option when you don't need fine-grained placement. Block-level markers are still the right tool when position matters. If many requests share a fixed preamble and differ only in the final question, the breakpoint belongs at the end of the shared portion, which you mark explicitly.